Imagine a support bot whose prompt says "answer directly without deliberating." On Claude Fable 5.1 that wording usually worked. After a move to Claude Fable 5.2, the bot still thinks before replying whenever it runs at `medium` or a higher level, because the sentence does not stop thinking there. The fix has two parts: take the sentence out of the prompt, and turn down the setting that governs the amount of thinking, which is effort.